A graduate student in a bioinformatics lab turned on usage reporting for her coding assistant so her advisor could see how much the lab relies on it. Since then the tool has stopped responding.

Anthropic's anthropics/claude-code-monitoring-guide repository has a troubleshooting entry for Claude Code becoming unresponsive after telemetry is enabled. It suggests three steps. The first is a clean installation through npm:

```bash
npm uninstall -g @anthropic-ai/claude-code
npm install -g @anthropic-ai/claude-code
```

The second clears Claude Code's cache and config by deleting their directory:

```bash
rm -rf ~/.config/claude-code/
```

The third is to restart Claude Code with a fresh configuration. Because the second command removes the config along with the cache, she starts again without her earlier configuration from that directory.